**A colleague told me GoPlus AgentGuard comes with over 20 detection rules, and that some of them deal with blockchain activity as well as dangerous commands. Did I hear that correctly?**

Yes. According to its listing in the Claude plugin marketplace, GoPlus AgentGuard, a security framework for AI agents, has "20+ detection rules". The listing names three areas that those rules cover: dangerous commands, secret exfiltration, and risky on-chain actions. Your colleague's point about blockchain activity matches the last of these. The area you didn't mention is secret exfiltration, meaning secrets being taken out of where they belong. The count is the listing's own figure, and it is given as "20+" instead of an exact number.